When a background task starts, completes or gets killed, a host built on the Claude Agent SDK for TypeScript receives an update about what is live. The same happens when a foreground agent moves to the background, or when a task's `description` changes, its `ambient` flag (true for tasks outside the session's work) changes, or its `parent_task_id` (the subagent that launched it) changes. That update is the system message `background_tasks_changed`, typed as `SDKBackgroundTasksChangedMessage`. Claude Code v2.1.203 is the earliest version that sends it.